# Scenario: why two colleagues see Claude Docs differently

Marco and Lena work at a company on an Enterprise plan that has zero data retention (ZDR) for Claude Code. Lena writes docs with Claude Docs daily, and Marco keeps running into limits.

Marco first asks Claude Code to turn his session into a runbook doc. In organizations with ZDR for Claude Code, Claude Docs isn't available in Claude Code. Lena works in chat and Cowork, where Claude Docs is available to such organizations, although it isn't covered by zero data retention there.

He then tries chat and still doesn't have the feature, so he asks an Owner. Owners and Primary Owners on Team and Enterprise plans switch Claude Docs on or off under Organization settings > Artifacts. Here it's on, but Enterprise owners can also restrict it to specific groups with custom roles, and Marco isn't in one of those groups. The Owner gives him access.

From his phone, Marco asks for the runbook, a long doc drawn from several sources. A request that size takes a larger share of his usage limit than an ordinary message, because Claude Docs counts toward the plan's usage limits along with the rest of his work with Claude.

The finished doc is private to Marco, as every new doc is to its creator. He wants Lena to read it, but the Claude app for iOS and Android can't change sharing settings. Back at his computer, he opens the doc and clicks "Share," the same step used for any artifact.